**Removing a credential from a vault with the Claude API**

To take a credential out of a vault, a developer sends an HTTP `DELETE` request addressed to that credential inside that vault. The vault's identifier goes after `/v1/vaults/`, and the credential's identifier goes after `/credentials/`, which gives the route `/v1/vaults/{vault_id}/credentials/{credential_id}`. In the Claude API this operation is named Delete a Credential, and it is a beta endpoint.